**New to the Python SDK here. I want to give one person in our Claude Enterprise org a $750 monthly cap. Do I pass 750?**

Pass `"75000"`. The Spend Limits API expresses money as strings in minor units of your organization's billing currency, which means cents for USD, so `"75000"` is $750.00. The method for a per-user override is `set`, and it takes a user scope plus the amount:

```python
client = anthropic.Anthropic()

spend_limit = client.beta.organization.spend_limits.set(
    scope={"type": "user", "user_id": "user_01AbCdEfGh"}, amount="75000"
)

print(f"id: {spend_limit.id}")
print(f"amount: {spend_limit.amount}")
```

The only supported period is `monthly`. You need an Enterprise Admin API key with the `write:spend_limits` scope, and the API is available to Claude Enterprise organizations only.